Four alert rules were the plan at an auction house: created and revoked, for each of the two credentials behind Claude's private route to the lot database. The developer searched for four event names and found only two.

Two is the right count. A Claude Enterprise MCP tunnel, which connects Anthropic to tool servers inside an organization's network, has a connect token and a setup token, and the Compliance API uses the same activity names for both kinds:

```
tunnel_token_minted    (a token of either kind was created)
tunnel_token_revoked   (a token of either kind was revoked)
```

With the Compliance API turned on, one rule per activity covers both tokens. Revoking the setup token after setup is recorded as `tunnel_token_revoked`, just as revoking a connect token is. These alerts shouldn't stand alone; the tunnel's certificate authorities also need a check after setup and on a schedule.